# Keeping users separate when using Go message threads

Each user of an application should have their own thread and their own parameter values, because a change to a shared slice, map or pointer can show up in a later request or an automatic resume. The cause is that message threads, a beta feature of the Anthropic Go SDK, use those values as passed and make no copy. The same sharing applies to the thread's `MCPServers` slice, which `Fork` and `NewToolRunner` use in common with the thread.